**Backlog ticket: credentials for the Linked billing back end**

**Summary.** Our service needs an identity with Anthropic and a way to authenticate to `auth.claude.com` before it can link customers through Linked billing. This feature of Claude Platform OAuth lets a customer's Claude organization pay for the Claude usage in our product.

**Subtask 1: obtain a client ID.** The client ID comes from an OAuth app, the record that registers our product with Anthropic. It is created in the Claude Console by an Admin of *our* Claude organization, not by the customer. Assign this to someone who holds that role.

**Subtask 2: authenticate the back end.** Workload Identity Federation lets our back end present a token from our own identity provider on its requests to `auth.claude.com`. The provider has to be an OpenID Connect issuer, and any such issuer works, so the one we already run qualifies. Anthropic publishes guides for common identity providers.

**Subtask 3: handle the code exchange.** After a customer approves our app, their browser brings a one-time code to our back end. The back end, not the browser, sends that code on to `auth.claude.com`. The reply carries OAuth tokens and the ID of the connection, which is the link between the customer's organization and our app.

**Done when:**
- The OAuth app exists and the service is configured with its client ID.
- Our identity provider issues tokens to the back end.
- A code exchange returns a connection ID and OAuth tokens.

**Risk.** Claude Platform OAuth is prerelease. Endpoints and parameters can change during the beta, so keep these calls together in one module.